**Q: If I upload our CFO's slide deck to the board-minutes skill in the corporate-legal plugin, how does it show up in the minutes?**

The deck becomes material for the discussion summaries. When meeting materials have been provided, the board-minutes skill in Anthropic's claude-for-legal GitHub repository tells Claude to pull summary content from the slides and the management presentation. The wording it points to is that the board "received and reviewed" a presentation, followed by a summary of what that presentation covered. For your CFO's deck, the relevant agenda item would record that the board received and reviewed it and then summarize its contents, with the level of detail still governed by your house format.